**Research in Unified Claude**

**Research** is an option in the **+** menu of the message box for Unified Claude users (the combined chat and task tab) in Claude Desktop on third-party platforms (3P), version 20.24353.0 or later. With it turned on, Claude searches the web and the user's connectors and writes a report with sources. Expect heavy usage: a single message with **Research** on can take dozens of requests to the organization's inference provider, and they count toward the user's token limit.